`final` is the status a Model Context Protocol (MCP) Specification Enhancement Proposal (SEP) receives when its sponsor verifies that the required artifacts are complete. Those artifacts are the specification text, the reference implementation and any required conformance test. The sponsor sets the status, and the PR is then merged. A `final` SEP becomes `superseded` when a newer SEP replaces it. Earlier in the workflow, a SEP in `draft` can move to `withdrawn`.